**Q: If an AI agent can find bugs in source code, can it also look for signs of trouble in our live environment?**

Yes, according to Anthropic's post "Preparing your security program for AI-accelerated offense". Under the label of proactive hunting against your own environment, the post says the same kind of agent that can find vulnerabilities in source code can hunt across your telemetry for misconfigurations and for indicators of compromise. On scheduling, Anthropic says you can run the hunt on the same cadence as your external attack-surface scan. It is one of three ways the post says AI can assist with response times, alongside first-pass alert triage and acting as incident scribe and parallel investigator.